Asking Claude to "help me get onboarded onto the small business plug-in" is the first step Anthropic recommends for a small business owner who wants to connect Claude to the tools the business already runs on. The request comes after installing the plugin, which Anthropic said in September 2026 is available on any plan. The plugin runs in Claude Cowork, handles back-office work, and is called Claude for Small Business.